Priya, a platform engineer, has been pasting her company's sign-in server settings and passwords into the container image, so she rebuilds it whenever a value changes. She is moving the Claude apps gateway to Kubernetes and wants a cleaner layout.

The Claude apps gateway is a single stateless Linux binary that coordinates through Postgres, so on Kubernetes it runs as a Deployment like any other stateless service. Priya mounts `gateway.yaml`, the config file that the gateway reads at boot, from a ConfigMap. She mounts the secrets from a Secret. Inside the YAML, she references each secret either as an environment variable or with the file syntax:

```
${file:/path/to/secret}
```

For the gateway's upstream credentials, she should prefer the platform's workload identity over static keys.